**Signing in to, reconnecting, or removing an MCP server in VS Code**

A Model Context Protocol (MCP) server used with Claude Code in VS Code may need a sign-in or a reconnect, or you may want it switched off. All three actions live in one place. So does removal, which is offered for servers saved at one of three scopes: local, user, or project. That place is the dialog that appears when you enter `/mcp` in the extension's prompt box.